**Q: I create a canvas in JavaScript, hand it to `renderVideo()` in the Zoom Video SDK for Web, and nothing appears. What's wrong?**

A canvas built with `document.createElement('canvas')` and never added to the DOM won't display. The canvas has to be in the DOM before you render to it. Be aware too that `renderVideo()` is deprecated in the Zoom Video SDK for Web, and `attachVideo()` should be used instead. If you must keep canvas rendering, use a canvas that already exists, as in the first half below (`stream` is the media stream from `client.getMediaStream()`):

```javascript
// CORRECT: Canvas exists before rendering
const canvas = document.getElementById('my-canvas');  // Already in DOM
await stream.renderVideo(canvas, userId, 640, 360, 0, 0, 3);
```

```javascript
// WRONG: Creating canvas but not adding to DOM
const canvas = document.createElement('canvas');
await stream.renderVideo(canvas, userId);  // Won't display!
```